**Decision guide: run a Claude Code skill inline or in a forked subagent**

A Claude Code skill either runs in the current conversation or, with `context: fork` in its `SKILL.md` frontmatter, in a forked subagent context. That choice changes what some other fields mean.

| Field | Without `context: fork` | With `context: fork` |
| :- | :- | :- |
| `model` | Model for the turn when you run the skill with `/name` | The subagent's per-invocation model |
| `effort` | Effort level for the rest of the current turn | The subagent's effort level |
| `agent` | Meant for forked skills | Subagent type to use |
| `background` | Does not apply | `true` by default |

**Do you need the result in the same turn?** A forked skill runs in the background by default. Set `background: false` so that the invoking turn waits for the subagent's result.

**Do you need a particular model?** `model` accepts the values that `/model` accepts, or `inherit` for the active model. For an inline skill, the session keeps its own model when Claude is the one that runs the skill. The same can happen in plan mode, in auto mode, or under model restrictions.

**Do you need a different effort level?** The options are `low`, `medium`, `high`, `xhigh` and `max`, and which ones are available depends on the model. The field overrides the session's effort level but loses to the `CLAUDE_CODE_EFFORT_LEVEL` environment variable.

**Must a tool be kept out?** List it in `disallowed-tools`, as a space- or comma-separated string or a YAML list, and Claude Code denies its calls while the skill is active; `AskUserQuestion` for a background loop is a typical entry. For an inline skill, the denial covers calls made after invocation until that turn ends. As with deny rules, `EndConversation` can't be blocked while any other tool remains.